Two graduate students are mapping farmers' markets across their state and need to turn street addresses into map coordinates. They have a few providers in mind and a very small budget, so they want to see the differences side by side before committing.

Comparing options is one of the uses that Jentic's listing in the Claude marketplace describes. Jentic searches more than 10,000 APIs from inside Claude, and the listing's example prompt for comparison is:

"Compare geocoding APIs on rate limits, auth, and free tier."

Geocoding is the conversion of addresses into coordinates, which is their task. Rate limits cap how many calls they can make, auth is how they sign in to the service, and a free tier is the usage a provider allows at no charge. The students can send that exact prompt to Claude with Jentic added.